An IT administrator has been asked to remove one conversation through Anthropic's Compliance API. Before sending anything, she has two questions: do the attached files survive the removal, and can she bring the conversation back if she picked the wrong one?

Both answers are no. The Delete chat endpoint takes the chat's identifier in the path:

```
DELETE /v1/compliance/apps/chats/{claude_chat_id}
```

This request permanently deletes the chat, and it takes all associated messages and files with it. It is a destructive operation that cannot be undone. Because there is no way back, she checks the `claude_chat_id` first. A call to `GET /v1/compliance/apps/chats/{claude_chat_id}/messages` shows the message history and file metadata for that chat, which lets her confirm that it is the intended conversation and see which files would disappear along with it.